Final verification is the last step of the redlining workflow in the docx skill of the resume-generator demo (anthropics/claude-agent-sdk-demos). Claude converts the finished document to markdown and greps the result to confirm that all changes were applied:

```bash
pandoc --track-changes=all reviewed-document.docx -o verification.md
grep "original phrase" verification.md  # Should NOT find it
grep "replacement phrase" verification.md  # Should find it
```

The step also includes checking that no unintended changes were introduced.